**Using the Go SDK. When something fails mid-run in a Claude Managed Agents session, do I have to parse an error string?**

You get a structured value. When an error occurs during processing, Claude Managed Agents (beta) emits `session.error`, which includes a typed error object, and that object contains a retry status. The names depend on the SDK language:

| Language | Error object | Retry field |
| --- | --- | --- |
| Go, C# | `Error` | `RetryStatus` |
| Java, PHP | `error` | `retryStatus` |
| Base name | `error` | `retry_status` |

In Go, read `Error` on the event and `RetryStatus` inside it. The retry status belongs to the error object, so look for it there and not at the top level of the event.